# Self-Test: Agent Skill Descriptions and File Layout

Try each problem about Agent Skills on Claude Platform before reading its answer.

**Problem 1.** What is the smallest form an Agent Skill can take?

*Answer.* One file, `SKILL.md`. It contains YAML frontmatter with the `name` and `description` metadata, followed by instructions in Markdown.

**Problem 2.** A PDF Skill has this frontmatter line. What is missing?

```yaml
description: Extract text and tables from PDF files, fill forms, merge documents.
```

*Answer.* The capabilities are listed, but the triggers are absent. Append a "Use when..." clause: `Use when working with PDF files or when the user mentions PDFs, forms, or document extraction.`

**Problem 3.** Which key terms appear in the trigger clauses below?

```yaml
description: Analyze Excel spreadsheets, create pivot tables, generate charts. Use when analyzing Excel files, spreadsheets, tabular data, or .xlsx files.
```

```yaml
description: Generate descriptive commit messages by analyzing git diffs. Use when the user asks for help writing commit messages or reviewing staged changes.
```

*Answer.* The first names file types and kinds of data: Excel files, spreadsheets, tabular data and `.xlsx` files. The second names user requests: writing commit messages and reviewing staged changes.

**Problem 4.** The PDF Skill gains long form-filling instructions that only some tasks require. How should they be added?

*Answer.* Bundle them as an additional file, such as `forms.md` next to `SKILL.md`, and refer to it by path from the body: "If you need to fill out a PDF form, read ./forms.md and follow its instructions." Claude loads a bundled file only when it is needed. Advanced material can go in `reference.md`, linked as `./reference.md`.